**Q: How do I update the owner baseline for claude-plugins-community from my own machine?**

Run the `owner-liveness-sweep` script in `refresh` mode from the root of the anthropics/claude-plugins-community repository:

```bash
MARKETPLACE_PATH=.claude-plugin/marketplace.json \
BASELINE_PATH=.github/owner-baseline.json \
MODE=refresh \
bash .github/actions/owner-liveness-sweep/scripts/sweep.sh
```

Then open a PR with the updated baseline. `MARKETPLACE_PATH` points at the marketplace file, and `BASELINE_PATH` points at the baseline, which maps owner logins to GitHub account ids. The `refresh` mode adds live owners not yet recorded and prunes those whose entries have left the corpus. It refuses to run while any `identity_changed` finding is present, so affected entries have to be reviewed first.